**Q: My MCP host doesn't fetch remote `$ref`s. When it hits one, I just skip that part of the schema and accept anything there. Is that fine?**

The first half is right and the second is not. SEP-2106, the Model Context Protocol (MCP) proposal created on 2026-01-06, says that schemas which fail to validate because of an unresolved external `$ref` SHOULD be rejected rather than silently treated as permissive. An external `$ref` is a reference that is neither a same-document JSON Pointer such as `#/$defs/Foo` nor an internal `$anchor`.

Declining to fetch it matches the proposal, which says implementations MUST NOT dereference network URIs automatically. Accepting any value in its place is the permissive handling that the proposal advises against. When the unresolved reference makes validation fail, reject the tool schema.